The size limits of the IP allowlist in the Claude Admin API (beta) cover the list, the request and the individual range. The list holds up to 1,000 ranges. One request can make up to 450 changes, counted as ranges added plus ranges removed. The broadest range that can be added is `/8` for IPv4 and `/32` for IPv6. A range or a list that already exceeds these limits is allowed to stay as it is.